**Worked example: a research agent with limited web access (Claude Managed Agents, Python SDK)**

The goal is a Managed Agent on `claude-opus-5-6` that searches only two sites, never fetches from one ad host, localizes its search results and caps how much page content enters the context. Managed Agents uses the beta header `managed-agents-2026-04-01`, and the Python call sits under `client.beta.agents`.

```python
client = Anthropic()

agent = client.beta.agents.create(
    name="Research Agent",
    model="claude-opus-5-6",
    tools=[
        {
            "type": "agent_toolset_20260401",
            "configs": [
                {
                    "name": "web_search",
                    "allowed_domains": ["docs.example.com", "arxiv.org"],
                    "user_location": {
                        "type": "approximate",
                        "country": "US",
                        "timezone": "America/Los_Angeles",
                    },
                },
                {
                    "name": "web_fetch",
                    "blocked_domains": ["ads.example.com"],
                    "max_content_tokens": 50_000,
                },
            ],
        }
    ],
)
```

All the restrictions live in `configs`, the array of per-tool entries inside the `agent_toolset_20260401` toolset. The search entry uses an allowlist, so only `docs.example.com` and `arxiv.org`, along with their subdomains, are reachable through search. The fetch entry uses a blocklist, which is possible because each web tool holds a separate list. `user_location` applies to `web_search` and localizes results, and `max_content_tokens` applies to `web_fetch` and caps the fetched content, here at 50,000.

The same agent can be configured in the Claude Console, in two places. Domain lists are set on the agent form, in the `web_search` and `web_fetch` rows of the **Built-in tools** card. The other two settings, `max_content_tokens` and `user_location`, are entered in the **Raw** view of the agent's configuration.